**Q: Building my first tool-using agent on the Claude API in Python. After Claude asks for a tool, what do I send back, and when do I stop looping?**

The Claude Cookbook's cost optimization notebook (August 9, 2026) runs up to 6 turns. After each response `r`, it does this inside the loop:

```python
messages.append({"role": "assistant", "content": r.content})
calls = [b for b in r.content if b.type == "tool_use"]
for tu in calls:
    if tu.name in TERMINAL:
        verdict = TERMINAL[tu.name]
if verdict or not calls:
    break
messages.append({"role": "user", "content": [
    {"type": "tool_result", "tool_use_id": tu.id,
     "content": execute_tool(tu.name, tu.input)}
    for tu in calls
]})
```

`TERMINAL` maps terminal tools, whose call settles the task, to verdicts, and `execute_tool` is the notebook's own tool runner. The loop ends on a terminal call or when no tools were called. Otherwise, one user message carries a `tool_result` block for each call.